`top_prompts` is a section of the JSON produced by `analyze-sessions.mjs`, the analyzer bundled with Anthropic's session-report skill for Claude Code. According to the skill's notes, its figures already include subagent tokens. It also rolls task-notification continuations into the originating prompt, so those continuations count toward the prompt that started them. It is one of the sections Claude skims before writing the usage report.